**Q: A Beta MCP extension I depend on says it's headed for the core spec. Can I plan my roadmap around that as a guarantee?**

Treat it as a signal only. SEP-3392 (Extension Lifecycle, created 2026-09-25) says the SEP that brings a Model Context Protocol extension into Beta SHOULD state an intended destination: becoming a Stable extension, or being promoted to Core, the core specification. That statement is not a commitment. The Extension Maintainers MAY change the destination while the extension is in Beta, and they SHOULD announce such a change the way they would a breaking change. The final decision belongs to the SEP that moves the extension out of Beta.